**Review comments on an operations handbook draft**

A platform team wrote an internal handbook for its self-hosted sandboxes in Claude Managed Agents (beta). In this setup the team's own worker process claims work items and runs tools inside the team's sandbox image. A reviewer flagged four sentences.

> "Anthropic scans our image, so we can skip checking its dependencies."

Remove this. Neither the sandbox image nor the runtime is inspected by Anthropic, and the worker build isn't verified. A supply-chain compromise in the image can't be detected from Anthropic's side, so checking the image is our task.

> "We rotate `ANTHROPIC_ENVIRONMENT_KEY` once Anthropic confirms a breach."

That confirmation may never come. This is the environment service key, which authorizes polling the work queue and submitting results. Anthropic is able to spot anomalous usage patterns, yet it can't know that the key was compromised. Rewrite the step: when we suspect a leak, we immediately revoke the key and generate a new one.

> "Tool outputs on the worker's disk get cleaned up under Anthropic's data lifecycle."

They don't. Session content that has reached our worker sits outside Anthropic's data lifecycle controls, and Anthropic can't enforce retention in our environment. We decide what to retain, redact or delete.

> "For the Google Cloud deployment, a new workspace confines the worker."

On Claude Models on Google Cloud (Anthropic managed), that isn't true. The worker there authenticates with the platform's credentials, and its IAM role applies to all workspaces in the Google Cloud project. Adding a workspace leaves the worker's reach unchanged, so each untrusted workload needs a project of its own.